**Granting an agent a fixed set of tools and nothing more**

Suppose an agent should have a short, known list of tools, with everything unlisted switched off. Claude Managed Agents (beta) expresses this by disabling the whole toolset and then opting tools in by name. On the `agent_toolset_20260401` entry, the disabling step is `"default_config": {"enabled": False, "permission_policy": {"type": "auto"}}`, and the opt-in step is one `configs` item per wanted tool. This Python SDK example allows three file-inspection tools, and adding `web_fetch` and `web_search` to the tuple would allow web research too.

```python
agent = client.beta.agents.create(
    name="Concurrency reviewer",
    model="claude-sonnet-5-6",
    system="Review only the files you are pointed at.",
    tools=[{"type": "agent_toolset_20260401",
            "default_config": {"enabled": False, "permission_policy": {"type": "auto"}},
            "configs": [{"name": n, "enabled": True} for n in ("read", "glob", "grep")]}],
)
```